**Design Note: Why MCP Appoints Lead Maintainers Instead of Electing Them**

*Context.* The Model Context Protocol (MCP) project had Lead Maintainers but no written rule for replacing one. SEP-2085, a Process SEP created 2025-12-05 and now Final, supplied that rule.

*Option rejected.* Holding an open election to pick the successor was considered. It was discarded because an election could disrupt the project and move slowly during a critical period of transition.

*Option adopted.* Succession runs through roles that already exist. When one or more Lead Maintainers remain, they appoint the successor, by majority vote if there are several. When none remain, the Core Maintainers appoint one by majority vote within 30 days, and until then the project operates by a two-thirds vote of the Core Maintainers. The stated aim is a fast handover that still has checks, supplied by the maintainer structure already in place.

*Compatibility.* Because SEP-2085 only adds procedures and leaves the existing governance structures unmodified, it raises no backward compatibility concerns.

*Security.* The proposal has no direct security implications. It does claim an indirect benefit: when succession is clearly defined, the project always has responsible stewards, and that continuity extends to security-related decisions.

As a Final SEP, SEP-2085 is kept as a historical record, so later changes to MCP are not captured in it.